Between a centrifuge spin and the next pipetting step, a cell biology technician has a few idle minutes many times a day, but never a free afternoon. She has abandoned long video lectures before, because she could not sit through them and forgot whatever she only watched.

AI Fluency for Scientists, a beta course on Claude Academy, suits a schedule like hers. Each lesson takes 2 to 7 minutes, which is short enough to finish during a wait at the bench. Most of the lessons are hands-on exercises in Claude, so she learns by trying things herself instead of only reading or watching. In practice she should have Claude open when she starts a lesson, since the majority of them ask her to do something in it.